**Q: I've written plenty of incident reviews, and I need two things from them: something concrete for credit discussions and something leadership will read. What should I ask Claude Cowork for?**

Put two explicit requests in the prompt. First, ask Claude to "quantify how many customers were impacted and for how long." That phrasing forces a number, and you can bring that number to the SLA-credit conversation, where credits under your service-level agreement are discussed.

Second, ask for "direct customer quotes." The voice of affected customers is the part of the review that leadership pays attention to, so request it by name in your Claude Cowork prompt.